Holding a Console Admin API key, a developer at a pet-food subscription business assumed it would cover everything in a new admin tool: safety cases, events, the staff roster, and stored chats.

The Compliance API matches credentials to endpoints more narrowly:

- **Safety Case endpoints** accept some Compliance Access Keys and Console Admin API keys, so a given key may or may not qualify.
- **The Activity Feed** takes any key carrying `read:compliance_activities`.
- **Reading a flagged message** takes an access token instead of a key.
- **All remaining endpoints** require a Compliance Access Key with the relevant scope.

The roster and the chats fall into the last group, so the Admin API key won't reach them. For those two features the developer needs a Compliance Access Key scoped for each, and the chat endpoints return Claude Enterprise data only.